**Pairing session: a Python grading job and its shared rubric**

Mira had 900 essays and one long rubric that opened every prompt. She planned to send them to Claude through the Message Batches API with prompt caching, which reuses a repeated prompt prefix. Her trial call in the Python SDK stopped at once with `AttributeError: 'Beta' object has no attribute 'prompt_caching'`.

"You copied that from an old example," Tom said, pointing at `client.beta.prompt_caching.messages.create(**params)`. "An SDK upgrade typically causes the same error. Write `client.messages.create(**params)`."

The trial passed, and she asked whether the default 5-minute cache would do for the batch.

"The 1-hour cache is typically better. Batch requests commonly need between 5 minutes and 1 hour to finish."

"So all 900 go in together with a 1-hour cache block?"

"The most cost-effective route splits them. Send a batch with exactly one request, containing the rubric and a 1-hour cache block. That writes the rubric to the 1-hour cache."

"And the other 899?"

"Submit them as soon as the first job is complete. You have to monitor that job yourself to learn when it finishes."

Mira wrote the plan as three lines: submit one priming request, watch the job until it completes, then submit the rest without delay. Tom added a note beside it that the method improves cache hits, while hits in a batch remain best-effort.